"You're debugging in circles" is how one customer described losing details to compaction, the condensing of context, after 100K+ tokens had gone into searches of Datadog, Braintrust, databases, and source code. A million-token window changed that workflow for them: searching, searching again, aggregating edge cases, and proposing fixes now happen in a single window. The tool in question was Claude Code, and Anthropic quoted the account when announcing general availability of 1M context.